A bike-shop repair assistant runs on Claude Opus 5.5, and its lead developer has drafted an audit that jumps straight to bug fixes. Her manager's first reply is "compared to what?" The audit concerns preserved thinking: on the Claude API, each thinking block is tied to the system prompt, tools and messages before it, so editing earlier turns invalidates later reasoning.

A preserved-thinking migration report answers that question in its first two sections. The opening one pins down the assumptions: scope, traffic classes, platform and model, enforcement status and quality bar. The Baseline section follows with three measurements taken on a slice of captured conversations:

- the share of conversations with a break
- the first-break turn, as median and range
- replayed-thinking coverage of the slice

Breaks are counted per conversation, because one stale block fails again on every later request and inflates per-request totals.